**How to review the growth-pulse defaults, using customer sentiment**

The growth-pulse skill belongs to Anthropic's small-business plugin in the anthropics/knowledge-work-plugins repository. Its file `small-business/skills/growth-pulse/reference/thresholds.md` holds green, yellow and red cutoffs for five views, namely customer sentiment, product performance, campaign return, funnel conversion and channel trend. Because the cutoffs are defaults for small and medium-sized businesses, they should be adjusted to the owner's actual targets.

1. **Read the top of the first pulse.** The pulse is the skill's report. A threshold that is still labeled "confirm with owner" should trigger a one-line note there, which tells the owner to correct it.

2. **Check the review score level.** The default uses the average over the trailing 90 days. A score of 4.3 or higher is green, 3.8 to 4.3 is yellow, and below 3.8 is red.

3. **Check the review score direction separately.** A flat or improving score is green. A decline of up to 0.3 is yellow, and a decline of more than 0.3 is red.

4. **Compare disputes and chargebacks with transaction count.** These are measured as a share of transactions, with yellow between 0.5% and 1%. Below that range the status is green, and above it the status is red.

5. **Note the exception.** Repeat purchase rate has only two levels. It is green when flat or improving and red when down more than 10% versus the prior period.

6. **Compare each cutoff with the business's own targets** and tune the ones that do not match.